**One stop button, three ways of listening**

Noah is adding a "stop watching" button to a desktop assistant. Depending on the server, the app asks for news on a timer, holds a connection open, or has news posted to a URL. He assumes one cancel message will cover all three.

The Model Context Protocol (MCP) Events extension (SEP-3415, created 2026-10-05, status Final) ends each delivery mode differently:

- **Webhook:** send `events/unsubscribe`. This is the only mode that uses the method.
- **Poll:** the subscription is implicit, so the client simply stops calling `events/poll`.
- **Push:** the subscription is scoped to the long-lived `events/stream` request, so the client closes or cancels that request.

Noah's button handler should branch on the mode. It stops the timer for poll, cancels the stream for push, and calls `events/unsubscribe` only for subscriptions created with `events/subscribe`.